**`input` on the `$.ui.mount` handle**

`input` is a method on the handle that `$.ui.mount` returns in a Claude Code mod test. Given a `key` and `text`, it types the text into the `Input` with that key and then presses Enter. Adding `kind: 'change'` makes it type without submitting. For a field that has `rows`, the text can hold `\n`. The handle is named `ui` in this TypeScript.

```typescript
// Types and presses Enter
await ui.input({ key: 'new-note', text: 'buy milk' })
// Types only
await ui.input({ key: 'new-note', text: 'buy milk', kind: 'change' })
```